After a laptop crash, a developer at a trivia night company has lost the text file where she noted the IDs of her bulk question-writing jobs. She needs all of them back, along with whether each one has finished.

The Message Batches API, which runs Messages API requests asynchronously, can enumerate an account's batches. In the Anthropic Python SDK this takes a short loop:

```python
import anthropic

client = anthropic.Anthropic()

for batch in client.messages.batches.list(limit=20):
    print(batch.id, batch.processing_status)
```

The `limit=20` argument does not stop the loop at the first page. Iterating the value returned by `list()` continues across pages until all Message Batches have been yielded. Each `batch` exposes `batch.id` and `batch.processing_status`, the two things she lost. For any batch whose status is `"ended"`, she can pass the ID to `client.messages.batches.results()`, bearing in mind that results stay available for 29 days after creation.